**How to switch on a Claude API beta from the Python SDK**

Four steps take a beta from its feature page to a working request. A beta is an experimental Claude API feature that is enabled per request by name. The example here is context editing.

1. **Copy the name from the feature's documentation.** For context editing it is `context-management-2025-06-27`. Send the string character for character, because the documented name is the one to use in every case.

2. **Read the suffix correctly.** Most beta names are built as `feature-name-YYYY-MM-DD`, and the trailing date records when the beta was released. It does not refer to the day of your request, so it stays as written. The pattern is typical and not a rule, which makes it unsafe for composing a name from memory: the feature called context editing has a beta name that begins with `context-management`.

3. **Pass the name through `betas`.** The Python SDK's `client.beta` namespace turns the list into the `anthropic-beta` HTTP header:

```python
client = Anthropic()

response = client.beta.messages.create(
    model="claude-opus-5-6",
    max_tokens=1024,
    messages=[{"role": "user", "content": "Hello, Claude"}],
    betas=["context-management-2025-06-27"],
)

print(response.content)
```

4. **Follow the feature after launch.** Betas may have breaking changes with notice, may be deprecated or removed, may carry different rate limits or pricing, and may not be available in all regions. The Claude Platform release notes carry updates to beta features. If something goes wrong in production, support is at https://support.claude.com/.